**Q: My stream parser discards blocks that never received any text. Could that be why my follow-up requests to Claude break?**

It could. On models with preserved thinking, such as Claude Haiku 5.5, a thinking block may have empty text and still be complete, because its `signature` holds the reasoning in encrypted form. A parser that throws the block away changes an earlier message, which can fail the prefix check and bring a 400 error.

Send back the whole `content` array of each response, in its original order, empty-text thinking blocks included. Stream parsers are one known way to break this; serializers and filters are the others, so review those layers as well. One exception to keep in mind is a turn that holds a `fallback` block, which has its own rule.